To complete a cloud account link in Anthropic's Verification Portal, you have the portal check the access setup that was run in your cloud, and then you close out the flow. The check starts when you click **Verify**. After the portal reports success, respond to whatever prompts remain and select **Done**. You arrive at the page for that AWS account, Google Cloud project, or Azure subscription, which shows the status **Linked**.